RAG for projects, Claude's retrieval augmented generation mode, turns on automatically when a project's knowledge approaches or exceeds the context window limit. Users have nothing to set up or configure. After activation, a visual indicator shows that the project is RAG-enabled. This automatic switch applies on the paid plans that include the feature, which are Pro, Max, Ultra, Team, and Enterprise.